`gsc-api-filter-compatibility` is a validation skill in GSC (Search Console) Optimizer - Automations.app, a plugin that can be added to Claude from the Claude marketplace. For Search Analytics in Google Search Console, it validates filter operators, dimension grouping, search appearance, branded classification and advanced search scope compatibility. The plugin's listing gives its purpose as repairing invalid API requests.